The `mock budget` progress line in Claude Code's `claude plugin eval` prints a case's call budget for `type: agent` mocks. Eval runs use mocks by default in place of a plugin's real MCP servers, and every `type: agent` mock in a run draws on this one shared budget. It equals four times the case's `max_turns`, which is 40 calls at the default of 10 turns. Calls answered from `.replay/` recordings count against it too.